**A Claude Managed Agents session finished last week and its transcript is still there. Shouldn't it be gone, like with zero data retention?**

That is expected. Sessions in Claude Managed Agents (beta, header `managed-agents-2026-04-01`) are stateful resources, and a session's transcript persists until you delete it. Finishing a session does not remove the transcript.

Zero data retention (ZDR) does not cover Managed Agents in general, because the product is not eligible for it. There is a single exception: self-hosted Managed Agents under Legacy ZDR. Both parts of that exception matter. Running your own workers qualifies only when you are under Legacy ZDR, so don't assume that self-hosting alone brings ZDR with it. To remove last week's transcript, delete it yourself.